**Q: I'm tired of retyping my background every time I open a chat with an AI. Should I set something up for every single task I do?**

Set it up for some tasks, not necessarily all. What you want is standing context, which Claude Academy's AI Capabilities and Limitations course illustrates with a project, saved instructions, or uploaded reference docs. It lets you stop re-explaining yourself to an AI model, which responds only to what is currently in its context window, the fixed-size workspace it can attend to. Some tasks need standing context to be worth running, while others work fine from a cold start, meaning a bare request with zero context. List your regular tasks and mark which group each one belongs to.